**After switching on streaming for my Claude browser agent's tool runner, what am I getting in the loop, and how do I read the full reply?**

Each item is a stream, and you ask the stream for its completed message. This applies when the SDK tool runner drives a browser toolset driver (beta in the Python and TypeScript SDKs) with streaming enabled. In Python, `runner` comes from `client.beta.messages.tool_runner` called with `stream=True`:

```python
for stream in runner:
    print(stream.get_final_message())
```

For TypeScript, `runner` comes from `client.beta.messages.toolRunner` with `stream: true`, and both the iteration and the read are asynchronous:

```typescript
for await (const stream of runner) {
  console.log(await stream.finalMessage());
}
```

The method names differ by more than casing: Python's has a `get_` prefix, while TypeScript's is simply `finalMessage()`.